A consultant setting up agents for an architecture firm has her own Anthropic login and needs to decide which programs should receive it, and which must not.

The openshell-policy design in anthropics/claude-quickstarts, which runs Claude Managed Agents tools in NVIDIA OpenShell sandboxes, lists the holders of the operator's API credential, which comes from `ant auth login` or `ANTHROPIC_API_KEY`. They are `ant apply`, the demo, `agentpolicy stop` and `agentpolicy resume`, and the reviewer service that decides agents' access proposals. The reviewer holds it in `claude` mode, and so that its circuit breaker can interrupt sessions.

The credential can create agents and sessions, run reviewer sessions, interrupt sessions, and free the work items of refused sessions. It never reaches the sandbox host's dispatcher or any sandbox. The poller claims work with the environment key instead, and each worker gets a session token.